A grant-writing assistant for small nonprofits works best when the stronger model's planning notes stay near 100 words. Its developer asked for exactly 100 and keeps seeing overruns.

In the Claude API advisor tool (`advisor_20260301`, beta), an executor model consults a more capable advisor model during generation. A word limit given by prompt is a soft constraint that the advisor can exceed, so request roughly 80 percent of the real ceiling. For a ceiling of 100 words, ask for 80.

Placement matters as well. Of the options Anthropic tested, a user-message line addressed to the advisor worked best:

```text
(Advisor: please keep your guidance under 80 words. I need a focused starting point, not a comprehensive plan.)
```

The agent framework can prefix this line once and leave it in place. If overruns are unacceptable, set `max_tokens` on the tool definition in the Messages API for a hard ceiling.